**Scan blocked our build, so the job just exits. Anything wrong with that?**

*We ship plugins from CI with the Claude Enterprise Plugins API. When the content scan blocks a build, calling the API again seems pointless, since the old version is still live.*

Make the call anyway. Finish every run with `POST /v1/organizations/plugins/{plugin_id}` and `{"served_version_id": "<the version you want served>"}`, including runs that promote nothing and runs where that version is already being served. A successful request sets the pin, which holds back your uploads, through the API again and cancels any wait.

The ID for such a run has to come from your own records, so save each version ID the pipeline sets. Reading the plugin's current `served_version_id` is unsafe, because it might name a version that was saved in claude.ai.